**Q: Before I download Anthropic's "A complete guide to building skills for Claude," I'd like to know what I'd actually get out of it. What topics does it teach?**

The guide, published January 29, 2026, is about skills, which let you teach Claude your workflows once and have them applied consistently. Anthropic lists four things readers will learn:

- technical requirements and best practices for skill structure
- patterns for standalone skills and for MCP-enhanced workflows
- patterns that have worked across different use cases
- how to test, iterate on and distribute skills

Common troubleshooting patterns are covered as well. Anthropic describes the overall range as running from technical requirements and skill structure through to testing approaches and troubleshooting.